An engineering manager deciding whether to send her team to a training session asks what they will actually write by hand. Anthropic's Deal Desk workshop has seven exercises on the Claude Managed Agents sessions API, walked through in `starter/README.md`. In order, they are: list sessions, create a session, send messages and outcomes, retrieve a session, bridge the event stream, confirm gated tool calls, and delete a session. Four of them cover a session's lifecycle. Listing uses `sessions.list` and creating uses `sessions.create` with the agent, environment, resource mounts and vault; both go in `app/api/sessions/route.ts`. Retrieving uses `sessions.retrieve` and deleting uses `sessions.delete`, both in `app/api/session/[id]/route.ts`.